A restatement request is the email draft that the Claude for Manufacturing supplier-quote-request skill has Claude prepare for an off-format bid, meaning one with a mandated field missing or in another shape. The buyer sends it. It names the missing fields, asks for the bid in the quote package's format, and must say nothing about other bids. The draft goes between these markers, with `HELD` as the alternative to `SENDABLE`:

```
=== SUPPLIER EMAIL — SENDABLE — <supplier> ===
=== END ===
```

A restated bid gets a new `bid_ref` that `supersedes` the old one.